# How to write parser tests for Claude structured outputs

Structured outputs on the Claude API hold Claude's JSON to a schema, either as a JSON output (the response itself) or as the input of a strict tool (a tool with `strict: true`). Your parser tests should reflect what the schema fixes and what it leaves open. Some rules and limits differ on Claude 5.5 and earlier models. The steps below use this support-ticket schema with `claude-opus-5-6`:

```json
{
  "type": "object",
  "properties": {
    "summary": { "type": "string" },
    "order_id": { "type": ["string", "null"] }
  },
  "required": ["summary", "order_id"],
  "additionalProperties": false
}
```

**1. Shuffle the keys in your fixtures.** The parser has to fetch values by name. Required properties in a JSON output follow the sequence of `properties`, but optional ones can land anywhere with most schemas, and a strict tool's input has no set order at all.

```python
import json

def parse_ticket(text):
    data = json.loads(text)
    return data["summary"], data["order_id"]

def test_order_does_not_matter():
    a = '{"summary": "Late parcel", "order_id": null}'
    b = '{"order_id": null, "summary": "Late parcel"}'
    assert parse_ticket(a) == parse_ticket(b)
```

**2. Include a `null` case.** A ticket might never mention an order, so `order_id` is required but accepts `null`. Requiring every property and allowing `null` for possibly absent data is good practice on any model, because it avoids losing values. If you also run Claude 5.5 or earlier models, count these properties, since each one uses up part of the limit on union types.

**3. Compare the keys you read with the keys you declared.** Objects must set `additionalProperties` to `false`, which restricts Claude to listed keys. If the parser starts reading `data["priority"]`, a test should fail until `priority` is added to `properties`, or to the class or schema you hand to the SDK.